**A valid token that one endpoint won't take**

A customer's access token can be current and still be turned away, because some Claude API endpoints don't accept that kind of credential. Message Batches is among them. For apps in the Claude Platform linked billing beta, the remedy is to change credentials and authenticate the request as the operator service account. You can recognize the refusal by its status and type, `403 permission_error`, with no error code attached.